If your Claude integration turns on `resumption`, or depends on the automatic resume offered by the SDK helpers, one refusal-handling option is ruled out for those requests. Both mechanisms belong to Resumable Messages, and neither can be used alongside client-side fallback. That is the name of the beta SDK middleware (`BetaRefusalFallbackMiddleware` in Python) that takes a refused Messages API request and tries it on the next model in a list.